Auto-reconnection is the fix that the Form Completion Assistant use case of the partner-built Zoom plugin (anthropics/knowledge-work-plugins) recommends for one common problem: a customer refreshes the page in the middle of a Zoom Cobrowse assistance session, while a support agent is guiding them through a form. The use case lists the refresh among its common challenges and points developers to an Auto-Reconnection Guide for the implementation.